Cache on Claude Platform is encrypted with Anthropic's key even when an organization has its own. It illustrates a boundary: data that isn't at rest, or whose time to live (TTL) is under 24 hours, sits outside CMEK (customer-managed encryption keys). Timing sets another boundary, since anything written before the organization's key took effect also remains under Anthropic's key.